CODE_OF_CONDUCT.md in Anthropic's GitHub repository anthropics/k12-teacher-skills sets out five expected behaviors for participants:

1. Use welcoming and inclusive language.
2. Respect differing viewpoints and experiences.
3. Accept constructive criticism gracefully.
4. Focus on what is best for the community and the project.
5. Show empathy toward other community members.

The repository holds the source code and evaluation framework for the agent skills that come with Claude for Teachers.